# Comparison: the individual and collective sides of Ask Aya

Alistair Stephenson, Chief Strategy and Impact Officer of the National Domestic Workers Alliance (NDWA), told Anthropic that the future of Ask Aya is both individual and collective. Ask Aya is NDWA's AI support tool for nannies, house cleaners, and home care workers, built on Claude. The two sides differ in whom they serve and how.

| | Individual side | Collective side |
|---|---|---|
| Aim, in Stephenson's words | "helping one worker in one hard moment" | "helping the workforce as a whole build more power" |
| Means he described | A broader set of features NDWA was exploring for care workers' day-to-day work | Understanding the patterns workers are facing across the economy |
| Specifics | Tools for documenting hours, understanding pay, preparing for hard conversations, contracts, benefits navigation, career growth, and on-the-job decision support | Stronger campaigns, policy work, and standards-setting at NDWA |

Stephenson attached conditions to the collective use. He said Ask Aya can help NDWA understand those patterns when this is "done safely and responsibly," and without compromising individual worker privacy. The individual features were described as under exploration at the time of the interview.

Ai-jen Poo, NDWA's Co-founder and President, explained why the organization looks beyond one-on-one help. She said a different level of impact can be achieved in community. In her view, a worker who is connected to a collective voice for the workforce reaches a different outcome than the worker could negotiate alone, and the difference applies both to that individual and to the whole workforce.